An IT coordinator at a university lab, Adaeze, keeps a spreadsheet of Claude API keys with a column that reads only "working" or "not working". It cannot tell her whether a dead key was switched off on purpose or is out of use for another reason.

The `status` field of the Claude API's `APIKey` object, the record that describes a key, is more precise. It holds one of four values: `"active"`, `"archived"`, `"expired"` or `"inactive"`. A key that was turned off with the Disable API Key endpoint, `POST /v1/organizations/api_keys/{api_key_id}/disable`, has the status `"inactive"`, and its requests are refused until it is enabled again. Adaeze can replace her two-word column with those four values, which keeps disabled keys separate from archived and expired ones.